**I've got the new connect token for our Claude Enterprise MCP tunnel. Should I have the old one killed right away so there aren't two live at once?**

Leave the old one active for now. The connect token is the credential that the tunnel client in your tunnel stack reads at startup, and an install of the stack disconnects when the token it uses is revoked. Revoking early would drop every install that you haven't switched yet.

Go through each install that uses the old token, whether it runs on Helm, Argo CD, `kubectl apply` or Docker Compose, and move it to the new token. Once no install uses the old one, ask an Owner to revoke it. A leaked token is a different case: follow the procedure for responding to a leaked credential.